**My parser has a branch for `role: "tool"`, which I assumed remote session transcripts would use for tool output. It never fires. Where do tool results live?**

They live inside `content`. In a Compliance API remote session transcript (Claude Enterprise), `role` is either `user` or `assistant`. Tool activity shows up as blocks in the `content` array, which holds three types: `text`, `tool_use` and `tool_result`. Branch on each block's `type`.

Each message also has `id`, `created_at`, `sent_by_user_id` and `content_unavailable`:

```json
{
  "id": "csev_01BcDeFgHjKmNpQrStUvWxY4",
  "role": "assistant",
  "created_at": "2026-07-01T17:04:06Z",
  "content": [
    {
      "type": "text",
      "text": "I'll start by reading the spreadsheet...",
      "truncated": false
    }
  ],
  "sent_by_user_id": null,
  "content_unavailable": false
}
```

These messages arrive in the response's paginated `data` array.